# Glossary: cached artifacts in the Claude Messages API

Three Messages API features leave your prompts and Claude's outputs unstored yet hold a technical artifact for a limited time. The entries below define each artifact and give its rating for zero data retention (ZDR, both Legacy and the beta Enterprise Frontier Safeguards version, EFS ZDR) and HIPAA readiness. Under EFS ZDR, "not stored" means not stored by Anthropic, and the ratings cover `api.anthropic.com` only.

**KV cache representations and hashes.** Prompt caching holds these in memory for the cache's time to live (TTL) and deletes them promptly after expiry. The feature is rated a plain "Yes" for both ZDR and HIPAA readiness.

**Fingerprint.** Cache diagnostics, requested with `diagnostics`, briefly retains cryptographic hashes and token-count estimates so that the next request can be compared with this one. Its ratings are "Yes (qualified)" for ZDR and "No" for HIPAA.

**Cached JSON schema.** Structured outputs cache the schema alone, for up to 24 hours since last use. The feature is "Yes (qualified)" for ZDR and is HIPAA eligible, with the rule that protected health information (PHI) must stay out of schema definitions.

**Grammar pipeline.** Structured outputs share this pipeline with strict tool use, which is enabled by `strict: true` on a tool. A strict tool's schema therefore falls under the same 24-hour limit and the same PHI rule.

**Yes (qualified).** The rating means that prompts and outputs are not stored, while a bounded, named artifact is kept briefly so that the feature can function.

**Customer-managed key exception.** When an organization under EFS ZDR uses a customer-managed key, structured outputs are turned off with Claude Fable and Claude Mythos models.